Claude Code's Chrome integration isn't limited to Google Chrome. It also works with Microsoft Edge and with other Chromium-based browsers such as Brave, Arc, Vivaldi, or Opera. Whichever of these browsers you use, the integration requires the Claude in Chrome extension at version 1.0.36 or later, and that extension is available in the Chrome Web Store.